After a rebrand, the code at Aisha's edtech company has a new primary color, two added spacing values and one retired gray. Aisha, the design lead, had filled the company's Claude design system from GitHub months earlier and written many notes in it. She fears that updating it means starting over.

She can run Sync from GitHub again on the same design system, the page that holds the brand's colors, type and components for Claude. Changed values update and new ones are added, so the primary color and the spacing values come through. Her usage notes, overview text, fonts and assets stay. The retired gray isn't dropped silently: if the code no longer defines a token, Claude lists it and asks before removing it. Design systems are a beta on Pro, Max, Ultra, Team and Enterprise plans and aren't offered on the Free plan.